**One project per team, one Anthropic organization per project**

A dedicated Google Cloud project is the unit for isolating a team's self-hosted Claude Managed Agents (beta) workers on Claude Models on Google Cloud (Anthropic managed). The reason is the worker's role, `roles/claude.user`, which covers all workspaces in the project where it is granted. Each team that needs separate access therefore gets its own project, and a separate project also means a separate Anthropic organization.